**Free help for a small team**

Mei co-founded a six-person startup that runs a social study app on Anthropic's API. Nobody on the team has set up child protection processes before, and there is no budget for consultants.

The Tech Coalition's Pathways program suits her situation: it is free and designed for startups and small to mid-sized platforms. The Tech Coalition is an industry alliance focused on preventing online child sexual exploitation and abuse, and Anthropic is a member. Pathways provides:

- templates for building a child safety program
- guidance on detecting child sexual abuse material (CSAM) and on reporting to the National Center for Missing & Exploited Children (NCMEC)
- help evaluating and accessing detection options
- insight into global regulatory requirements
- support on emerging risks such as financial sextortion and AI-generated harms

Mei can contact the Tech Coalition team for an initial consultation. Anthropic does not require this program.